The membership system at a climbing gym chain offers thirty operations, including refunds and account deletion. Its new assistant only has to answer questions about class times and wall closures, yet the setup script hands over everything.

When a self-hosted sandbox worker in Claude Managed Agents (beta) wraps an MCP (Model Context Protocol) server as custom tools, declare only the tools you intend the agent to use. Every wrapped tool's name, description, and results are untrusted input in the model's context. In Python, filter the result of `list_tools()` before declaring:

```python
WANTED = {"list_classes", "get_wall_closures"}
listed = await mcp_session.list_tools()
custom_tools = [
    {
        "type": "custom",
        "name": tool.name,
        "description": tool.description or tool.name,
        "input_schema": tool.inputSchema,
    }
    for tool in listed.tools
    if tool.name in WANTED
]
```

Custom tools default to `always_allow`, unlike the MCP toolset's `always_ask`, and this snippet sets no `permission_policy`, so add one to each tool.